**A manual role change that didn't stick**

*Q: This is driving me a little crazy. I changed a colleague's seat tier by hand on the Users page in Claude for Government, and later it was back to the old value. We sync from our identity provider. Is this a bug?*

That is expected behavior. While directory sync (SCIM provisioning) is connected in Claude for Government, your directory is the source of truth, and a role or seat tier that you set by hand can be overwritten.

For a change that lasts, use one of two places. You can make it in the directory itself, by changing the group in your identity provider. Or you can change Group mappings, under People in the organization's admin view, where directory groups are mapped to seat tiers and roles.